**My claude.ai connectors vanished from cloud sessions on our self-hosted runner, and I see no error anywhere. Where should I look?**

Check whether the runner host has a `managed-mcp.json`, the file administrators deploy to fix the set of MCP servers for Claude Code. If a cloud session runs on a host where that file is deployed and Claude Code can read and parse it, Claude Code skips the claude.ai connectors and other servers that the cloud host passes in through `--mcp-config`, with a few exceptions. A self-hosted runner counts as such a host.

The session itself gives the user no hint about what was dropped. Claude Code lists the skipped servers in a warning written to its stderr, and a self-hosted runner logs that warning at the `debug` level, so look there.